**Hiding a Claude Code session and bringing it back**

A saved conversation can be hidden from the Claude Code session picker by archiving it. First check the keyboard hints in the picker. If `ctrl+e` is listed, highlighting a session and pressing `Ctrl+E` archives it, and the same key unarchives one that is already archived. Seeing archived sessions again, or hiding them once more, takes `Ctrl+S`, which is available when `ctrl+s` is among the hints.